`/v1/organizations/federation_rules/{federation_rule_id}` is the Claude API path for one federation rule, identified by `{federation_rule_id}`. It serves two operations:

```
GET  /v1/organizations/federation_rules/{federation_rule_id}
POST /v1/organizations/federation_rules/{federation_rule_id}
```

The first is Get Federation Rule, which retrieves the rule, and the second is Update Federation Rule, which updates it. Both require an OAuth access token with the `org:admin` scope and do not accept Admin API keys.